On Claude Sonnet 4.6, a million prompt tokens can be billed four ways: $3 as base input, $3.75 when written to the cache for 5 minutes, $6 when written for 1 hour, and $0.30 when read back as a hit or refresh. The two write prices are 1.25 and 2 times base input. The read ratio is specific to the model and varies across the lineup. The last three figures are the Claude API's prompt caching prices.